A caller who wants to handle one kind of failure apart from the rest needs a type or a value to match on. Providing one, in line with the error design the SDK already has, is a rule for all client libraries. A new error type comes only after the existing ones have been considered for reuse, and a group of related failures may get a type of its own. The original error must be preserved as the cause. These rules are written in `CLAUDE.md`, the contributor guide of the anthropic-sdk-typescript repository.